# Troubleshooting: GitHub copies in a Cowork project are missing or have stopped following the repository

This entry applies to organizations that deploy Claude Desktop with their own model provider and have set up the GitHub connector, with the project coordinator off. There, a Cowork project can hold "copies": text files that Claude Desktop copied from a repository to your computer.

**The copies disappeared when I opened the project's page.** Check three causes: you disconnected GitHub, your organization turned it off, or your GitHub account lost the ability to open the repository. Any of these removes the copies the next time the page is opened or Claude starts work in the project. The files come back once Claude can open the repository with your account again. A failure to reach GitHub is not the cause, and neither is an ended sign-in, because the copies stay in both cases.

**After an export, the files no longer follow the repository.** Copies travel with exported work, and also when your organization changes the organization ID it sets for the app. In the new place they are ordinary files, and Claude Desktop doesn't ask GitHub about them. Add the repository again; newer versions land beside the earlier copies.

**The copies aren't on my organization's server.** Unchanged copies go to the server, as ordinary files, only if your work is imported there. With no import they remain on your computer, and Claude Desktop gives no notice. Even with an import, a repository's copies stay behind if not all of them fit, if you've shared the project there, or if Claude Desktop signs in to the server with a shared key and not as you. In those three cases Claude Desktop names the repository.